`VIDEO_SDK_TOKEN_ENDPOINT` holds the URL from which a macOS desktop app fetches its Zoom Video SDK token. The macOS Video SDK reference of the partner-built Zoom plugin (GitHub repository anthropics/knowledge-work-plugins) marks it as required and describes its use as "Desktop app token fetch URL". Unlike `ZOOM_VIDEO_SDK_KEY` and `ZOOM_VIDEO_SDK_SECRET`, which are found in Zoom Marketplace, this variable takes its value from the developer's own backend deployment config.